**How to keep the prompt cache intact across a multi-turn Claude API agent session**

Prompt caching on the Claude API depends on a matching prefix, so certain mid-session changes invalidate it. These steps set up caching for an agent loop and then handle two common changes without losing it.

**1. Place the cache breakpoints.** For a multi-turn agent, combine two mechanisms. Set one explicit breakpoint on the static system prefix, and turn on top-level automatic caching for the conversation tail. The second part applies only where automatic caching is available.

**2. Deliver new instructions as a message, not as a system prompt edit.** Rewriting the system prompt partway through a session invalidates the cache. On models that support mid-conversation system messages, add a message of this shape to the end of `messages[]`:

```
{"role": "system", ...}
```

No beta header is required. The cached prefix is untouched, and a supporting model treats the message as an instruction with operator authority rather than as user text.

**3. Use the fallback when the model lacks that support.** If the agent's model does not accept mid-conversation system messages, put the new instruction in a `<system-reminder>` text block inside the user turn. The system prompt still stays unedited.

**4. Hand cheaper work to a subagent.** Changing the model in the middle of a session also invalidates the cache. When a sub-task can run on a cheaper model, spawn a subagent on that model and leave the main loop on the single model it started with. On Managed Agents, that subagent is an entry in the `multiagent` roster.